A finance manager at a mid-sized distributor keeps her company's numbers in NetSuite and wants to put questions about them to an AI assistant. She wonders whether Claude can reach that data at all. The Claude marketplace has a listing for this purpose, titled NetSuite, at claude.com/marketplace/plugins/oracle-netsuite. Its headline reads "Connect Claude to NetSuite data for analysis & insights". The listing describes itself as "A flexible and scalable way to connect Claude to NetSuite and use AI to query and analyze NetSuite data." That matches her goal, since querying and analyzing are the two activities it names. To begin, she opens that page and uses the link labeled "Add to Claude", which opens in a new tab.